Reply mode, which sets how Claude takes part in a Slack channel, is a Claude Tag setting that can't be cleared. A request that clears a stored reply mode returns `400`. When syncing settings from version control with the Claude Tag API, leave reply mode out of the request unless the configuration declares one. A setting that is left out keeps its value. The API is in beta, and only Claude Enterprise organizations have access.